**Q: I got a restricted-model notice in Claude Code, but it began with the name of one of my subagents. Did my whole session get moved to another model?**

No, your session keeps its own model. When the notice about a model being `restricted by your organization's settings` starts with the name of a subagent, skill, or command, only that subagent, skill, or command runs on the replacement model.

To stop the notice from returning, check whether the restricted model is set in the `model` frontmatter of that subagent, skill, or command, and remove or update the value. If it needs the restricted model, ask your organization admin to enable it.